**Worked example: three teams, three admin credentials**

Administrative credentials on Claude Platform let a program run an organization. Depending on the credential, that means handling members, invites and workspaces with the Admin API, reading activity records with the Compliance API, or reporting with the Usage and Cost Analytics API. Three teams each want such a program.

**Team A manages its organization at `platform.claude.com`.** That is a Claude Console organization, so it can use a Console Admin API key or a token with the `org:admin` scope; both reach the whole organization. The team picks a key. An admin opens `platform.claude.com/keys/admin-keys`, clicks **Create admin key**, enters a name, chooses a key expiration and clicks **Add**. The `sk-ant-admin01-` secret appears in full once and goes straight into the secrets manager. No scope selection exists for this key. It works for the organization where it was made, with the Admin API, the Usage and Cost Analytics API, the legacy Usage and Cost API, the Rate Limits API, the Claude Code Analytics API and the Compliance API Activity Feed (provided the Compliance API was enabled first). Through beta endpoints it can also read the IP allowlist.

**Team B manages its organization at `claude.ai`.** This is Claude Enterprise, which uses an Enterprise Admin API key. Unlike Team A's key, its reach is set by its scopes.

**Team C uses Claude Platform on AWS.** It uses the AWS platform's credentials in place of an Admin API key. The equivalent rule applies on Claude Models on Google Cloud (Anthropic managed).